**Q: An example I copied from claude-code-playground doesn't run anymore. Will Anthropic support me on this?**

There is no support for it. Entries in the anthropics/claude-code-playground repository are provided as-is, and the README gives no guarantee that they still work. The Anthropic DevRel team does maintain the repository, but it warns that examples may break as three things change underneath them: Claude Code, the Claude API and the models. An entry that worked when it was written can therefore stop working later, and the repository makes no promise of help when that happens.